"(local mode)" is the label that Anthropic's HIPAA configuration for Claude Enterprise organizations attaches to Claude Code and Cowork, as in "Cowork (local mode)". It means a local session, as opposed to a session that runs in the cloud. Local sessions run in one of three places:

* Claude Code in the terminal
* Claude Code in the Code tab of Claude Desktop
* Cowork in Claude Desktop

The VS Code and JetBrains extensions for Claude Code aren't part of it.